**Decision guide: four ways to work with a Cowork project**

Where an organization deploys Claude Desktop with its own model provider, the way you begin determines what Claude can reach in a Cowork project. Everything below assumes that kind of deployment.

**Start a task on the project's page** when you want the project's model. A project remembers the model that you pick in it, and tasks started on its page start on that model. Your other tasks and chats keep theirs.

**Start a task from New with the project selected** when the project's folders are ordinary ones on your computer. The task can use the project's files and those folders. It doesn't get a folder on a network drive (on a Mac, on any other disk), one reached through a symbolic link, or one that doesn't answer in a second or two. A folder that came with an import, or that you added in an older Claude Desktop version, is missing until you add it again. The app lists the missing folders for Claude, except when your first message is a command such as `/compact`.

**Use a chat in the project** when you want Claude to read the files in the project's folders. Selecting a file that Claude read opens it beside the chat. If your organization has turned on the project coordinator, Claude can also search the web, open web pages and use your organization's connectors in the project's own chat, under the same settings as in a task.

**Move an existing task into the project** when the files you added to the project are enough. A moved task can use those files but not the folders connected to the project, and it keeps that access if you move it out again.